Schedules that an administrator paused or archived can begin starting sessions again on self-hosted Claude Managed Agents, for example those of a person who left the team. This happens after restoring a backup that predates the pause or archive, since the restore reverses those later changes to scheduled deployments. To prevent it, pause the restored schedules before any server is started.